**What should I look for when auditing sandbox code for Claude API restrictions?**

*I inherited several scripts that run in Managed Agents sandboxes with `limited` networking. Which patterns are risky?*

Claude Managed Agents (beta) restrictions come into play when `allowed_hosts` lets sandbox code reach `api.anthropic.com` and the code calls the Claude API. Search the scripts for code that does any of the following:

- Uses a key or token belonging to another Claude organization
- Creates or updates agents, sessions, environments, or deployments
- Saves vault credentials through API calls
- Changes memory stores through API calls
- Redeems a fallback credit

These are examples of affected cases rather than a complete list. Move the affected calls out of the sandbox to keep them working.